Rafael builds small add-ons for his sales team. One of them installed on a colleague's machine with no question at all, while another triggered a prompt, and he wants to know what decides it.

Claude Desktop on third-party (3P) normally asks whether to continue when a user installs, uploads, or turns on a plugin that the organization didn't provide. In version 20.10192.0 or later, it skips the question for a plugin that starts nothing on the device by itself. An example is a plugin holding only remote MCP servers and skills that don't pre-approve tools with `allowed-tools`. When Claude Desktop can't tell what a plugin starts, for instance because it can't read the files first, it asks.

In version 20.3155, it doesn't ask about an uploaded plugin that holds only text and nothing that can run code or give Claude a tool.